**Extracting a city name as JSON with Claude**

A program that parses Claude's reply, expecting an object such as `{"city": "Paris"}`, should give the Claude Messages API a JSON schema for that object. The schema is nested under `format` inside `output_config`, and the feature is called structured outputs. The JSON is only dependable when the response's `stop_reason` is `end_turn`.

```json
{"output_config": {"format": {
  "type": "json_schema",
  "schema": {
    "type": "object",
    "properties": {"city": {"type": "string"}},
    "required": ["city"],
    "additionalProperties": false
  }}}}
```